When a request mentions an "offering memorandum", an "info memo" or "sell-side materials", or uses the words "CIM", "draft CIM" or "confidential information memorandum", it matches the trigger phrases of one skill in the Investment Banking plugin of anthropics/financial-services. Designed for people who are organizing company data for a sale process, drafting a Confidential Information Memorandum or preparing sell-side materials, this skill is called cim-builder.